**Q: Access Transparency is on across our organization. Anything to watch for before we send traffic for customers who don't have Enterprise Frontier Safeguards?**

Yes, those requests can be refused. A customer without Enterprise Frontier Safeguards (EFS) is served with an unmarked user profile through the workspace without EFS. With Access Transparency enabled, Anthropic can turn such requests away because the user profile hasn't been approved. The risk exists whether Access Transparency covers your entire organization, as in your case, or only the workspace without EFS.

Ask your Anthropic account team how to serve these customers, and have that conversation before the first of these requests goes out from your platform.